**Q: Only getting 20 agents back from Bedrock. Can I set the limit to 500 and get them all at once?**

No, 500 is over the cap. On the List Agents endpoint for Claude Managed Agents on Amazon Bedrock (`GET /anthropic/v1/agents`, beta), the optional `limit` query parameter sets the maximum number of results per page. Its default is 20, which explains what you're seeing, and the highest allowed value is 100:

```
GET /anthropic/v1/agents?limit=100
```

If you have more than 100 agents, a single response can't hold them all. Take the `next_page` cursor from the response and send it as the `page` query parameter to fetch the following batch.